**Who has to reach the reply listener**

Only your runners need network access to the place where Claude's test replies are collected, because the Stop hook that sends them executes on your own infrastructure. The collector has two duties: take the hook's POST, and keep the reply until the test requests it. An existing webhook receiver can do this, as can a small HTTP listener started within the CI job. This collector is the driver side of the remote test runner setup for Claude Code self-hosted environments (Team and Enterprise plans, public beta), and runners find it through `E2E_REPLY_URL`.